A field sales manager has a ritual. Each evening, when new Claude sessions stall on his home network, he toggles Wi-Fi off and on and starts another session. It never helps, because the sessions keep pointing at the company proxy that he used all afternoon.

The step he needs in Claude Desktop on 3P is to quit the app and open it again. That clears the proxy it remembers. Once the app has been given a proxy for the inference endpoint (the gateway URL or provider endpoint that sessions send requests to), it hands the same one to new sessions while the OS or PAC (proxy auto-configuration) answer is direct, SOCKS, or absent. Starting another session therefore reuses it.

Local Code sessions can skip an unreachable proxy by themselves when the answer is direct and the endpoint accepts a connection, except those that a corporate launcher starts.